**itinovo CRM: an overview of the Claude plugin**

itinovo is a CRM, or customer relationship management system, made for travel agencies, tour operators and DMCs (destination management companies). The itinovo CRM plugin, listed in the Claude marketplace, lets a person do their itinovo work by talking to Claude.

The marketplace listing describes the plugin's reach as a run of everyday agency jobs. On the selling side, it says users can take a client's request and get a draft quote from it, follow up quotes that are still waiting for an answer, and convert old offers into templates. For suppliers and programmes, it covers loading suppliers' price lists and confirmations and setting up groups and events. The listing also names operational and financial work: reviewing the week's departures and preparing their documents, looking over the agency's numbers, recording a client's emails on the booking, and entering a period's invoices and payments into the accounting software.

Two kinds of component make up the plugin. The first is a connector called Itinovo Crm, which connects to api-crm.itinovo.com. The second is a set of skills, each covering one named job. Those shown on the listing include:

- confirm-with-suppliers
- follow-up-open-quotes
- import-clients
- load-supplier-price-list
- log-client-emails
- offer-to-template

Several skill names match jobs in the general description. Following up quotes corresponds to follow-up-open-quotes, loading price lists to load-supplier-price-list, and making templates from earlier offers to offer-to-template.